`~/.claude/settings.json`, the user's own Claude Code settings file, can cause the first-run connectivity check to be skipped. The condition is that the machine has no managed settings and the file names a gateway with `forceLoginMethod` and `forceLoginGatewayUrl`. The check in question tests `api.anthropic.com` and `platform.claude.com` before the sign-in step. Before v2.1.295, Claude Code ran it even with this user-level gateway configuration.